A wedding-planning app's agent needs two kinds of access. It adds fittings and tastings to each couple's account at an outside calendar service, and it queries a vendor directory exposed as an OAuth-protected MCP server. The developer's first draft passes tokens around by hand for both.

Claude Managed Agents handles the two cases with different features. Vaults store per-user credentials for third-party services. You register a couple's calendar credential once, then reference it by ID when you create a session for that couple.

The vendor directory does not involve any couple's identity, since the agent is the caller. Workload authorization grants fit there: they are short-lived signed grants that let an agent call an OAuth-protected MCP server as itself, and they leave you no secret to store. The deciding question is whose identity the call uses, a user's or the agent's own.